**`structuredContent` has to be a JSON object, right? I've been wrapping my counts in `{"value": ...}`.**

The wrapper isn't required. In the Model Context Protocol (MCP) specification version 2026-07-28, the `structuredContent` field of a tool result can be any JSON value: an object, array, string, number, boolean or null. A tool that counts things can return a bare number, and a tool that lists things can return an array. The constraint comes from the tool's `outputSchema`, the optional JSON Schema that describes its expected output. When a tool defines one, the value in `structuredContent` has to conform to it, so a schema that describes a wrapper object still requires that object.